**Dependencies of in-place plugins from a local marketplace (Claude Code)**

A relative-path plugin loaded in place, from a marketplace you added from a local path, gets no automatic Node.js dependency install: Claude Code doesn't install packages into the source directory. You have two options. Install the dependencies in the source directory yourself, or install them from a hook into `${CLAUDE_PLUGIN_DATA}`, the plugin's persistent directory, which is kept across updates.